When an approval needs a name, Claude asks for it rather than lifting it from the account in use. When a record passes from one skill to another, the person sees a summary while the record itself is saved, and raw YAML stays out of the reply. Memory blocks go to wherever the plant keeps its memory. These three conventions come from `shared/replies.md` in Anthropic's Claude for Manufacturing plugin, and the `supplier-escape-to-alternate-source` skill, which sources around a supplier that caused a defect, applies all of them.